What can a federated Claude API token do, and for how long? With default settings it has the access of a workspace API key and lasts 3,600 seconds. The lifetime can be as short as 60 seconds or as long as 86,400. Both properties come from the Workload Identity Federation rule that the JWT matched: the duration from `token_lifetime_seconds`, and the permissions from the OAuth `scope`, whose default value is `workspace:developer`. Rules created through certain product flows come with the scope locked.